**A question box over a customer's own documents**

A vendor sells a Claude-based tool that lets a client's employees ask questions about their company's handbooks and project files. Employees phrase questions however they like and see Claude's answers as written. The vendor reasons that covering only company documents keeps the tool restricted.

Claude Platform classifies offerings as promptable or non-promptable, and this domain or company-data assistant is promptable. That holds whenever end customers can ask in their own words and get Claude's answers as written, even when the assistant covers one field or only their company's documents.

Such an assistant is non-promptable only if it meets three conditions together. It answers solely from sources the developer controls, it checks each reply against those sources, and it declines everything else. Unless the vendor builds all three, the tool should be classified as promptable.